**Textbook passage: giving Claude hands for software built for people**

An inventory screen in an old desktop program and a supplier portal that exists only as web forms share one trait: code has no programmatic interface to call. The browser and computer toolsets in Anthropic's Python and TypeScript SDKs cover this case. An agent built on them operates the application through a web browser or on a desktop.

Which tool Claude uses depends on where the application lives.

The *browser use tool* is for webpages. Claude navigates to a page, reads what is on it, and interacts with it. The supplier portal belongs here. In either SDK, you run this tool through the browser toolset class, which is in beta.

The *computer use tool* is for a desktop. Claude receives screenshots of the desktop and acts through the mouse and keyboard. The inventory program belongs here. You run this tool through the computer toolset class, which is in beta in the same two SDKs.

Neither toolset includes a browser or a desktop. The work is divided between the SDK and the developer. On the SDK's side are the agentic loop and whatever checks you configure. On your side are the browser or desktop itself and the *driver*, the component that operates it. The SDK is the connection between Claude and that environment.

A project plan for the supplier portal therefore needs a line for the browser and its driver, and a plan for the inventory program needs one for the desktop and its driver.